Reviewers at Lena's company expect specs in a fixed order of sections, and they stumble when a document arrives shaped differently. Her workaround has been to generate a general-purpose spec and then spend an afternoon cutting and pasting it under the team's headings.

In Claude Cowork she can skip the rearranging by naming her organization's template file in the prompt. She places `prd-template.docx` in the working folder, the folder on her machine that Cowork reads from and writes to, and includes an instruction like this:

```
Then draft it in prd-template.docx
```

Naming the template sends the draft into her team's section order and depth. The resulting PRD (product requirements document) reads like one of the team's own documents and not like a generic spec. A real template is also one of the inputs that moves a Cowork draft further than rewording the prompt does.